**Do I need to rebuild my agent to change where it runs?**

No. An agent definition in Claude Managed Agents (beta) is the same for both environment options, so the agent you used with Anthropic's cloud container is the one you keep. What changes is the environment ID that your new sessions and deployments reference. To have them run tools on infrastructure you control, give them the ID of a newly created `self_hosted` environment.